A two-person startup makes weather briefings for sailing clubs. Everything it runs is on Google Cloud, and the founder assumes an agent that works through forecasts in a session is out of reach there, so she has begun writing her own loop.

Claude Managed Agents is offered on her cloud, through Claude Models on Google Cloud (Anthropic managed). It is supported on four platforms, in beta on each:

- Claude API
- Amazon Bedrock
- Claude Platform on AWS
- Claude Models on Google Cloud (Anthropic managed)

Amazon Bedrock and Claude Platform on AWS are two separate entries. Because the feature itself is in beta, it has a beta header value, `managed-agents-2026-04-01`. The founder should record that exact string in her configuration and note in the project plan that the dependency has beta status.